A finance lead asking where to manage the company's subscription to Claude Platform on AWS should look to AWS. The models run on Anthropic-managed infrastructure, but the service is a commercial integration in which billing and access go through AWS, and AWS commitment retirement stays the same as it was on Amazon Bedrock. Discounts or private offers negotiated for Bedrock don't carry over automatically. The place to handle the subscription and billing is AWS Marketplace.